**Architecture decision record: protecting MCP servers past the proxy of a Claude Enterprise MCP tunnel**

**Context.** Claude reaches our ticketing MCP server through an MCP tunnel. Our proxy decrypts each incoming request and passes it along a route, which points to an internal host and port. The tunnel's encryption goes no further than the proxy.

**Decision 1: use an `https://` route.** With an `http://` route, the proxy-to-server hop travels unencrypted. Our network wants encryption on that hop, so we choose `https://` and add the certificate authority (CA) setting that such routes need in the proxy settings.

**Decision 2: require OAuth on the server.** We follow the MCP authorization specification, for three reasons:

- The tunnel presents no authentication to our MCP servers.
- The proxy doesn't verify who calls it, so any process able to reach it, internal ones included, can reach the servers behind it.
- The TLS session from Anthropic doesn't establish that Anthropic originated a request. Anthropic's restriction on tunnel access blocks internet callers, but a system between Anthropic and the proxy can inject requests despite it.

An open action is to check whether OAuth sign-in through the tunnel must be set up as well.

**Decision 3: move the health check.** Every path on the route's host and port is exposed through the route, so each path gets authentication. The exceptions are sorted by kind. OAuth metadata, token and registration endpoints may stay open on the routed port. The health check, which must answer without sign-in, moves to a port that no route points to. The same placement applies to metrics and to any MCP server that has no sign-in.